The Anthropic Sandbox Runtime evaluates each network connection in a fixed order:

1. A `network.deniedDomains` match denies.
2. A `network.allowedDomains` match allows.
3. `network.strictAllowlist` denies.
4. A match in the list registered for the id the connection presents allows.
5. The ask callback decides if there is one; otherwise the connection is denied.

The list in step 4 is a per-command allow list added with `registerCommandNetworkLists`, and the ask callback is the optional second argument to `SandboxManager.initialize`.